A freelance programmer prefers tools that stay on her laptop. She dislikes signing up for another hosted service, and she would rather not pull in JavaScript packages just to make her projects searchable for Claude. Is there a code search option that avoids both?

Lumen, a semantic code search plugin made by Ory Corp, is presented that way. Its listing in the Claude plugin marketplace calls the search local and ends its description with "no cloud, no npm." npm is the package manager used for JavaScript.

The listing also says what Lumen uses: it indexes the codebase with Go AST (abstract syntax tree) parsing, embeds it with Ollama or LM Studio, and offers vector search to Claude through an MCP (Model Context Protocol) server. The "no cloud, no npm" wording is the listing's claim about Lumen itself.